Subtitle conventions at a film-localization studio live in a GitHub repository that the editors update often: line lengths, timing rules, checking scripts. The studio's subtitling agent runs on Managed Agents, and its developer has been copying these conventions into the opening prompt of each job.

Agent Skills remove the copying. A Skill is a folder with a `SKILL.md` file and optional scripts or templates, loaded on demand so that guidance need not be repeated across conversations. Managed Agents offers two ways to supply Skills:

- Attach them in the agent's `skills` array.
- Load them from a GitHub repository mounted on the session.

Because the conventions already live on GitHub, the developer organizes them as Skills and mounts the repository on the session. The `container.skills` field belongs to the Messages API, which configures Skills differently. He also reviews every bundled file, since Skills should come only from trusted sources.